Claude Opus 5.6 costs $4 for input and $20 for output per million tokens, half the $8 / $40 charged for Claude Mythos 5.2 and Claude Fable 5.2. Claude Sonnet 5.6 halves the price again, to $2 / $10, a quarter of the Mythos and Fable rate. Claude Haiku 5.5 starts from $0.10 / $0.50. Each of the five models offers a 1M-token context window and 128K tokens of max output. Mythos 5.2 requires verification.